Delaying a reply to Claude makes sense only when slow work is in progress and Claude has asked for nothing except a pause. Anthropic's example Python async tool loop for the Claude Messages API applies that test to the `wait` tool. If both conditions hold, the answer is withheld until a running call completes or the time limit passes, and it travels with the late results in a single message. If nothing is running, the reply is instant. A companion tool call also means instant replies to every call, so that its first result isn't postponed.